An elevator repair company has used a technician help assistant, built on Claude, since the product's early days. Its requests pass through a linked workspace, meaning a Claude Platform workspace tied to one customer's user profile. The company now holds its own storage bucket, and the assistant's developer hopes to connect it without touching any routing. She then notices that this workspace is on Legacy zero data retention (Legacy ZDR).

The feature that works with a customer-held bucket is Enterprise Frontier Safeguards (EFS), and it can't be turned on for a workspace on Legacy ZDR. Her plan therefore needs two items in place of one: create a new linked workspace for the elevator company, then move that company's traffic to it. Customers whose linked workspaces are not on Legacy ZDR follow a different route, where EFS is turned on in the existing workspace through the Admin API.